**"Our problems are hard, so turn it all the way up"**

An engineer building a compiler-migration agent on the Claude API argues that difficult work obviously deserves the maximum thinking setting, and the team has paid for it ever since without measuring.

Difficulty alone does not justify high effort, the parameter that scales thinking and tool-call depth. In Anthropic's published long-horizon coding runs, the highest settings bought little for a large multiple of the cost. On one deep-research benchmark, scores were nearly level across `low`, `medium` and `high` while cost per task climbed.

Only an effort sweep shows whether more effort still buys accuracy on this agent's workload and model. The team should vary `output_config.effort` alone, finish every sample request at one level before starting the next, include a known hard case, and stub any tools that mutate real state. A gap of a task or two in single runs is noise.